Birdwatchers log their sightings in an iPhone app with a companion Mac version, and both versions use App Attest when they call Claude. In late 2026 the developer shelved a trip-planning feature because she wanted Claude Opus 5.6 for it and the apps could not call that model.

That limit changed on January 5, 2027, when iOS and macOS apps that use App Attest became able to call Claude Opus 5.6 and Claude Fable models. The change named those two Apple platforms, so it covered both of her apps. For the trip planner, Claude Opus 5.6 (`claude-opus-5-6`) is the suggested starting point for most workloads. Claude Fable 5.2 (`claude-fable-5-2`) is meant for demanding reasoning and long-horizon agentic work. An organization that uses zero data retention should check the data retention requirements before choosing either Claude Opus 5.6 or Claude Fable 5.2.